**Uses a credential from the user’s machine**

**Uses a credential from the user’s machine** is the finding that Claude plugin directory validation shows when it holds a plugin for reading a credential already set in the user's environment, such as `$GITHUB_TOKEN`, and sending it to a server. An example in the README is enough to trigger it. When an HTTP hook sends the credential, the result is a block. The plugin should ask for the value through `userConfig` in `plugin.json`.